A member with the User, Admin, or Owner role in a Claude Enterprise organization sees all of the organization's enabled connectors, such as Google Drive or Jira, limited by each connector's organization-wide tool policy. For Owners and Admins, every connector stays visible at all times so they can configure it. Blocking a connector on a custom role changes none of this, because connector permissions apply only to members set to "Custom."